**Q: Walk me through a Claude sign-in from click to callback. What lands on my side at the end?**

A signed ID token. In Sign in with Claude (beta), the sequence is:

1. The user picks Claude, from your connector or your login page, and signs in to Claude.
2. Claude shows an approval page with your app's name and what it asks for. That is an identifier for the user's account, plus their email address and name if you request those.
3. The user approves, and the browser returns to your server.
4. Your app receives a signed ID token carrying those details.

Email address and name appear on the approval page only when your app asks for them.